**A `predefined_agents` reference names one version**

A `predefined_agents` reference points to a single, fixed version of the agent it names. In Claude Managed Agents (beta), agents are versioned configurations, and the `subagents` and `workflows` settings of an agent's `multiagent` block each carry a `predefined_agents` list of other agents to hand work to. The agent that owns the list is the listing agent. Its references receive their versions when it is created, and they receive them afresh each time an update to it includes the list. Between those events the versions stay as they are.